A warehouse supervisor has made a shift schedule with Claude and wants the rest of the company to find it. He also wants to know he can pull it back if it goes out of date.

The schedule is an artifact, something made by describing it to Claude, and his company's Explore page is where coworkers find shared artifacts. To share it there, he makes sure the "Show on Explore" setting is on. Before doing so he should check its contents, because a coworker's own version may include the original's files and any saved data that coworker can see.

Removal works from two sides. Anyone can take their own work off the Explore page, so the supervisor can withdraw the schedule himself. Owners of the organization can remove anything, including his schedule. Company Explore pages come with Team and Enterprise plans.